# Looking Things Up Versus Changing Things in the Rootly Plugin

The Rootly plugin for Claude handles incident management from the IDE. Four of its components show a useful contrast: two gather information, and two change something only after the user explicitly confirms.

| Component | Starting point | What it does | Confirmation step |
|---|---|---|---|
| `alert` | A Rootly alert's short ID | Retrieves the alert record, event timeline, related alerts in the same group and any attached incident | None described in the listing |
| `ask` | A natural language question | Translates the question into Rootly API calls and returns structured answers | None described in the listing |
| `announce` | An active incident | Drafts a stakeholder-facing status update, then posts it | Explicit confirmation before posting |
| `cover` | A team or schedule | Lists upcoming on-call shifts and creates an override placing the user on the chosen one | Explicit confirmation before the override is created |

The two information-gathering components differ in how narrow they are. `alert` triages one specific alert and is meant for when a page arrives. `ask` is open-ended, accepting questions about incidents, on-call, services and reliability data.

The two that make changes affect different people. An update from `announce` goes out to stakeholders, and the listing calls it useful for incident commanders sending public-status-page or internal updates. `cover` is how a user offers to take someone else's on-call shift, and the listing labels it a write action.